SlickTrip, a travel plugin in the Claude marketplace, offers alerts on several kinds of target. An alert can follow a specific fare, a hotel stay, a seat, or a row with two seats together. It can also follow a bucket list, which covers a route or a place with flexible dates and a price the user is willing to pay. Once the alert is set, SlickTrip keeps checking on its own.